Deploying Claude Code managed settings to a device that has never had any carries a risk for Claude Desktop on 3P: the new settings can take the place of Claude Desktop's policy, sandbox included. An administrator rolling out such a file, for instance to turn off the hooks that users add, avoids this by keeping one line in it when it is the device's first managed settings:

```json
"parentSettingsBehavior": "merge"
```